The Ninout connector for Claude, the official plugin for building Ninout forms in chat, includes these tools for creating and adding form elements:

```
create_survey
create_question
add_answer_item
create_sub_item
create_logic
create_collector
create_complete_action
create_variable
create_questionnaire_variable
create_lookup
create_ai_lookup
create_service_integration
```

Eleven of these twelve names begin with `create_`. The exception is `add_answer_item`, which uses `add_`. Variables appear twice, as `create_variable` and `create_questionnaire_variable`, and so do lookups, as `create_lookup` and `create_ai_lookup`.